Tavily is a Claude marketplace connector that gives Claude real-time access to the web, and its listing names two practical uses among others. The first is grounding answers in live data. The second is optimizing token usage, which the listing says Tavily does by extracting relevant content. These uses are stated by Tavily's own marketplace entry.